To judge whether a California appeal date looks plausible, a clinic student has two rough benchmarks. For small claims, the mark is around 30 days from the clerk's mailing of notice of entry (CCP § 116.710, limited de novo scope). For a civil notice of appeal, it is around 60 days from notice of entry (CRC 8.104), subject to confirming whether the trigger is the notice being served or mailed. Both are listed in the California plausibility bands of Anthropic's legal-clinic plugin.